A ski resort's guest assistant should learn about lift and trail changes as they come in. Some updates contain a dozen lines and some contain none, and the developer needs to know how to package them for a live Claude Managed Agents session.

The fit is a `system.message` event, which adds system-level context for the current turn and all later turns. It has a `type` and a `content` array of text items:

```json
{
  "type": "system.message",
  "content": [
    {"type": "text", "text": "The summit chairlift is on wind hold."},
    {"type": "text", "text": "The beginner slope closes at 3 p.m."}
  ]
}
```

`content` takes between 1 and 1000 text items. The app should therefore skip the event when there is nothing to report, and keep any single event to 1000 items or fewer. The agent's primary model has to support the event, as Claude Haiku 5.5 does and Claude Sonnet 5 does not.